`anthropic-version` is an optional string header on List Invites (`GET /v1/organizations/invites`), an endpoint of the Claude API's beta organization API that lists the organization's invites. The curl call below sets it to `2026-10-21`. It also sends an `Authorization` header carrying a bearer token taken from the `ANTHROPIC_API_KEY` environment variable.

```bash
curl https://api.anthropic.com/v1/organizations/invites \
    -H 'anthropic-version: 2026-10-21' \
    -H "Authorization: Bearer $ANTHROPIC_API_KEY"
```